A school supplies distributor put its staff on a Claude Enterprise plan, and Dev, a buyer there, joined weeks ago. He still has an older personal Claude account on the same email and now wants to fold it into the company one. He is signed in to the personal account and isn't sure where to begin.

On both Team and Enterprise plans, the migration of a personal account can be started from Settings > Account at any time after joining. Team plan users are also prompted when they accept the invite.

Dev should start from his organization account, not the personal one. He first switches by clicking his initials or name in the lower left corner, then opens Settings > Account. Not everything moves, and the personal account closes and is deleted afterward.